**I've written my Python function for Claude to use as a tool. Can Claude work out how to call it from that, or is there another step?**

There is another step. Once the tool function exists, you write a JSON schema for it. That schema tells Claude which arguments the function expects and how the function should be used. Think of it as documentation aimed at Claude: Claude reads it to understand when your tool is worth calling and how to call it properly. A full tool specification carries a `name`, a `description`, and an `input_schema` that lists the arguments. When a well-written function is paired with a detailed schema, Claude has what it needs to use the tool correctly during a conversation.